# Help desk questions about Claude Desktop restarts

These answers apply to Claude Desktop in third-party (3P) deployments.

**Why did Claude Desktop close while I was away?**
It probably installed an update. After downloading one, the app restarts when 10 minutes have gone by without a Claude window in use and without a task running. A Mac reopens the app by itself. On Windows the app may remain closed until someone opens it again.

**Will an update interrupt my export?**
That idle restart waits while an export or import that someone started is still running.

**Can a forced restart cut off Claude in the middle of a task?**
No. The enforced restart, which applies when an update is still uninstalled at the end of the enforcement window (72 hours by default), waits while Claude is working on a task. It also waits while the update server gives no answer. Both waits hold whether or not the administrator has set `autoUpdaterEnforcementHours`, the key that shortens the window.

**A machine sits unused with a Claude window in front. Can it update earlier?**
Administrators can set `autoUpdaterIdleRestartHours`, which lets an update install sooner on an idle device where a Claude window stays in front. The number of hours should be lower than the enforcement window.

**Where do updates come from?**
By default, macOS and Windows devices fetch them automatically from Anthropic's update server. On Linux, apt delivers new versions of the standard package, and it does so regardless of how `disableAutoUpdates` is set.